**Palette of the light Claude button**

The light Claude button is the version that the `claude-button` class gives on its own, for sign-in or Linked billing in Claude Platform OAuth (beta; details can change). It has five colors, which an app may not alter:

| Part | Color |
| --- | --- |
| Background | `#FFFFFF` |
| Text | `#141413` |
| Border | `#87867F` |
| Background on hover | `#F5F4ED` |
| Logo | `#D97757` |